**Using the Anthropic Python SDK with Managed Agents. How do I get Claude's server-side OpenTelemetry spans to appear inside my own trace?**

Set up SDK tracing in your application, then make the SDK call while one of your spans is active. Here `client` is your Anthropic client and `session` is an existing session, reached through the `beta` namespace:

```python
from opentelemetry import trace

tracer = trace.get_tracer("my-service")

with tracer.start_as_current_span("summarize_issues"):
    client.beta.sessions.events.send(
        session.id,
        events=[
            {
                "type": "user.message",
                "content": [{"type": "text", "text": "Summarize the open issues"}],
            },
        ],
    )
```

You get three levels: your span holds the SDK span, and the SDK span holds the API span. Route all of them to one observability platform, so that it can display them as a single trace.